Tracking customer-managed encryption keys (CMEK) at Anthropic involves two separate questions with two separate answers. "What did Anthropic do with my key?" is a matter of key operations such as wrapping and unwrapping data keys, which the audit log in your cloud can record. "What changed in my CMEK configuration?" is answered by a feed that lists configuration changes and leaves key operations out: the Compliance API Activity Feed.